**Q: We have one Zoom app that our users rely on, and I was planning to try my changes directly on it. Is one app enough?**

The partner-built Zoom plugin advises against relying on a single app. Its deployment guide for Team Chat and Chatbot integrations, in Anthropic's knowledge-work-plugins GitHub repository, says to keep a "dev" app and a "prod" app. The stated reason is to avoid breaking production while iterating. In your case, the app your users depend on would serve as the "prod" app, and a separate "dev" app would take your experiments. The guide gives this advice under local testing, next to its suggestion to expose your local development host over HTTPS with a tunneling tool for webhook testing.